**I'm building a directory of MCP servers. I assumed I'd request an API key for the MCP Registry and then query it live whenever a visitor loads a page. Is that right?**

Both assumptions need correcting. No key is involved, because the MCP Registry's REST API is unauthenticated and read-only. Its base URL is `https://registry.modelcontextprotocol.io`.

Live querying is the wrong pattern too. The MCP Registry does not provide uptime or data durability guarantees. A directory like yours is an aggregator, meaning a downstream consumer of the registry, and aggregators are expected to scrape on a regular but infrequent basis, for example once per hour, and persist the data in their own data store. Your pages then read from that store. The registry is also in preview, so breaking changes or data resets may occur before general availability.